**We keep a week of logs for most services. Is that enough for Claude on Microsoft Foundry, or is there a recommended window?**

A week is shorter than what Anthropic recommends. For Claude in Microsoft Foundry, the recommendation is to log your activity on at least a 30-day rolling basis. That history serves two purposes: understanding your usage patterns and investigating potential issues. Thirty days is the suggested minimum, so a longer window also fits the advice. You set up the logging in your Azure subscription, and Azure Log Analytics is the tool for querying and analyzing the request/response logs that you collect.